**Which request field makes Claude stop and reason after a tool returns? I've gone through my Python Messages API call twice looking for it.**

There isn't a dedicated field. Reasoning between tool calls is called interleaved thinking, and it ships as part of adaptive thinking, where Claude determines when a result needs more thought. In the Messages API it is on by default. If you want to read that reasoning in each response of your loop, set `display` to `"summarized"`:

```python
response = client.messages.create(
    model="claude-opus-5-6",
    max_tokens=16000,
    thinking={"type": "adaptive", "display": "summarized"},
    tools=tools,
    messages=messages,
)
```

Here `client` is `anthropic.Anthropic()`, and `tools` and `messages` are your own lists. Claude Opus 4.5 and Claude Haiku 4.5 are the exceptions: they interleave only with the deprecated extended thinking plus a beta.